**When does the PR badge in Claude Code update? Mine never shows up at all.**

*I just pushed and expected the footer to change. I also have a traffic-limiting env var set, could that be it?*

Claude Code refreshes the pull request status in the footer as soon as certain commands succeed in the session: a `git push`, or a `gh pr` command that changes the pull request, such as `gh pr create` or `gh pr merge`.

Your environment variable could well be the cause. With `CLAUDE_CODE_DISABLE_NONESSENTIAL_TRAFFIC` set, Claude Code doesn't check pull request status at all, and it skips GitLab merge request status too.